# Recording an author and version in an Agent Skill

To note that a skill comes from `example-org` and is at version `"1.0"`, an Agent Skills author nests both properties one level down in the YAML frontmatter of `SKILL.md`. The version number is written as a quoted string, and the mapping that holds it takes string keys and string values.

```markdown
---
name: pdf-processing
description: Extract PDF text, fill forms, merge files. Use when handling PDFs.
license: Apache-2.0
metadata:
  author: example-org
  version: "1.0"
---
```

The parent of those nested keys is the optional `metadata` field, shown here after another optional field, `license`.